The `tres-erp-rule-suggestions` skill in the TRES Finance plugin for Claude Code lists four ways to analyze the presync report, the XLSX export showing how current ERP rules map transactions to accounts. First, `no_account_matched` errors are direct input for rule gaps. Second, the distribution of `COA Mapping Rule` values shows which rules are active and how much falls to the default. Third, debit and credit per account validate that the accounting makes sense. Fourth, net balances on clearing accounts flag imbalanced clearing flows.